**Q: I've read that under GPLv3 a prominent menu entry can be enough for showing legal information in an app's interface. True? And what would it have to say?**

True. The GNU General Public License version 3 calls this displaying "Appropriate Legal Notices". An interactive user interface does so to the extent that it includes a convenient and prominently visible feature that displays an appropriate copyright notice and tells the user three things: that there is no warranty for the work (except to the extent that warranties are provided), that licensees may convey the work under the license, and how to view a copy of the license. Where the interface presents a list of commands or options, such as a menu, a prominent item in the list meets the criterion. The third-party notices of anthropics/skills reproduce this definition for FFmpeg 7.0.2.